A single wrong character in a model ID is enough for the Claude API to answer 404. Writing the version with a dot, as in `claude-sonnet-4.6`, is such a mistake; the correct form uses a hyphen, `claude-sonnet-4-6`. Developers avoid the error by taking the ID exactly as the models documentation lists it, or by using an alias such as `claude-opus-5-6`.